**Resuming on another host or in a serverless environment**

Passing a session ID to `resume` in the Claude Agent SDK normally requires the session's file to be on the machine making the call. That is a problem when a conversation begins on one host and continues on another, or when the agent runs in a serverless environment. The transcripts, which hold the conversation history, need to be mirrored to shared storage, and the Agent SDK does this through a `SessionStore` adapter.